A new user profile can need a minute or longer before it reaches Claude Models on Google Cloud (Google managed). The profile is created in an organization on another platform, usually the Claude API, and its ID attributes requests to an end customer. Because of that delay, create the profile when the end customer signs up. Avoid creating it just ahead of the customer's first request.